A former employee's email address, as it was on the day they attested to a security control in claude.ai, can still be read after they leave or their account is deleted. So can their user ID and the request's IP address and user agent, all of it personal data. Any key that covers the organization and holds `read:compliance_activities` or `read:org_audit` has this access. The values sit in the Security posture attestation activities they caused, in the Compliance API Activity Feed.